Borrowed code is causing trouble for a developer building a bedtime-story site. A stream reader copied from an old tutorial assumes every incoming message is a bare payload with no label, and handles them all in one catch-all path. He wants to know whether that assumption matches what Claude sends.

The Claude API streams with server-sent events (SSE). SSE has two styles: a data-only event carries just its data, while a named event also carries an event name. Claude API version `2023-06-01` introduced a new streaming format in which all events became named events rather than data-only events.

A reader written for the initial `2023-01-01` release therefore has the wrong model of the stream. For the format introduced in `2023-06-01`, the story site's reader should look at each event's name and route on it. Anthropic may add new streaming event types within a version, so unknown names need a harmless path.